Helm, Argo CD, `kubectl apply` and Kustomize are four of the ways to set up the MCP tunnel stack for Claude Enterprise, and the Helm setup path covers all of them. The fifth is Docker Compose, which deploys the stack on a Linux host and has its own setup path. Two of these methods, `kubectl apply` and Kustomize, require your own server certificate. For a new install, follow the chosen setup from its start.